**Our database stores the ID of each message in a Claude Managed Agents conversation. For messages passed in `initial_events`, do I have to wait a while before IDs exist?**

No waiting is needed, though you do need one more request. Each event in `initial_events` is validated and persisted in list order, with a server-assigned ID, before the create call returns. The create response just doesn't echo the events. Read them back by listing the session's events, as in this Python SDK call:

```python
events = client.beta.sessions.events.list(session.id)
```

Here `session` is the object returned by `client.beta.sessions.create(...)`. The result is the same as if you had posted those events to the send-events endpoint immediately after creation. Skip the list call if you don't need the IDs.